Whether tool outputs and conversation content are kept, redacted or removed from your systems is a decision governed by your own policies. That material travels through the worker of a self-hosted Claude Managed Agents sandbox (beta) and remains in the environment you run, where Anthropic cannot observe how the worker treats it. In the shared responsibility model, this developer-owned item is log retention and session content.